**Q: Right now I regex Claude's prose to figure out which bucket a comment belongs in. Is there a feature meant for this?**

There is, and it is called structured outputs. On Claude Platform, you send a JSON schema along with the request, and Claude's response follows that schema. Sorting content such as customer feedback into categories is one of its intended uses: the category comes back as JSON in the shape you described, so your code reads a field and acts on it instead of matching patterns in sentences.

A feedback schema might ask for a category, a confidence score, a list of tags and a sentiment. The feature is stable, and it works on a specific list of supported models that includes `claude-opus-5-6`, `claude-sonnet-5-6` and `claude-haiku-5-5`.